After several rounds of revisions with Claude, a nonprofit program director is happy with her grant report. Her habit has been to select the text, paste it into a blank document and repair the headings by hand before sending it to the board.

She can skip the copying when Claude has made the report with file creation, the feature that lets Claude produce documents, spreadsheets, presentations and PDFs directly. Once she has finished iterating, she has two ways to finalize and share the file: click Download, or open it in Google Drive. The Google Drive icon sits beside the Download button in the file preview.

Generated documents such as reports, memos and technical papers can be downloaded or exported to Google Drive in one click.